The Convex connector for Claude, which brings official Convex guidance into Claude, exposes four tools:

```
add_convex_to_existing_project
get_convex_scaling_guidance
get_runbook
start_convex_app
```

The tool `start_convex_app` helps begin a new app, `add_convex_to_existing_project` covers bringing Convex into a project that already exists, `get_convex_scaling_guidance` handles scaling topics, and `get_runbook` reads the Convex runbook.